**Q: I'm new to protocol writing and using Anthropic's clinical-trial-protocol skill from the anthropics/healthcare repository. What belongs in the summary at the front of its template, and what goes in the introduction?**

In `FDA-Clinical-Protocol-Template.md`, Section 1 is the Protocol Summary, and it holds three parts: 1.1 Synopsis, 1.2 Schema and 1.3 Schedule of Activities (SoA).

Section 2, the Introduction, also has three parts: 2.1 Study Rationale, 2.2 Background and 2.3 Risk/Benefit Assessment. The last of these is split further into 2.3.1 Known Potential Risks, 2.3.2 Known Potential Benefits and 2.3.3 Assessment of Potential Risks and Benefits. The schedule of activities therefore belongs with the summary, while the rationale, background and weighing of risks against benefits belong in the introduction.